**Q: I filled in `inferenceModels` for Claude Desktop so it would stop asking our gateway for a model list, but `/v1/models` requests keep arriving. Most entries are full IDs, and one just says `sonnet`. Is that a problem?**

That one entry is enough to cause it. `sonnet` is a bare tier alias, a name for a Claude tier with no specific model ID, and Claude Desktop on third-party (3P) can't resolve it without discovery through the gateway's `/v1/models` endpoint. Any list containing such an alias therefore keeps discovery on. Replace it with the full model ID your LLM gateway accepts. With full IDs in every entry, the app skips the call, provided `modelDiscoveryEnabled` isn't `true`.